**Q: Does Zoom have a separate app type for each kind of authorization? I figured four flows meant four app types.**

Four use cases map onto just two app types, according to the `zoom-oauth` skill in the Zoom plugin for Claude (anthropics/knowledge-work-plugins). The skill names the use cases Account Authorization, User Authorization, Device Authorization and Client Authorization. Account Authorization is the only one that uses the Server-to-Server app type. User, Device and Client Authorization all use the General app type. Those three differ in grant type, the value that identifies the OAuth flow: `authorization_code` for User, `urn:ietf:params:oauth:grant-type:device_code` for Device and `client_credentials` for Client.